Two needs come up once a Managed Agents agent and its environment are under Terraform: starting a session now, and starting sessions at regular times. Neither is met by declaring a session, because sessions aren't resources in the Anthropic Terraform provider. For an immediate session, have the configuration output the required values (the agent's `id` and the `environment_id`) and build the session request from them. For sessions that begin on a schedule, the feature that fits is a scheduled deployment.